Jam is a listing in the Claude Marketplace, found at claude.com/marketplace/plugins/jam. Its stated purpose fits in one line: "Record screen and collect automatic context for issues." In other words, Jam pairs a screen recording with context that is gathered automatically about the issue being reported. The listing carries an "Add to Claude" button, which is how a user adds Jam to Claude.